**Getting audio jitter, bitrate and packet loss in the Zoom Video SDK for Web**

Jitter, bitrate and packet loss for audio are available to apps built on the Zoom Video SDK for Web. They are read as `data.jitter`, `data.bitrate` and `data.avg_loss`, so the packet loss value sits under the name `avg_loss`. The payload that contains `data` also has a `type` field. To receive it, register a listener with `client.on` for the event named `audio-statistic-data-change`.

```javascript
client.on('audio-statistic-data-change', (payload) => {
  console.log(payload.type, payload.data.jitter, payload.data.bitrate, payload.data.avg_loss);
});
```